**Q: As far as I know, on Claude Enterprise you have to pick: make someone an Owner, or control their models and connectors with custom roles. Is that still the tradeoff?**

That used to be the choice, because Owners get their permissions from the Owner role directly and skip custom roles. Owner access (beta) changes this. It is a custom role permission that grants all the admin permissions of an Owner, so a user can have full admin access while their capabilities, connectors, and models are still governed by the custom roles assigned to their groups.

It matches the Owner role, not the Primary Owner role. It applies only to users whose role is set to "Custom" and who are in a group assigned to that custom role.